**Conditional spread and `??` when shaping API results**

Conditional spread and the `??` operator are the two TypeScript patterns for optional data in the sample search handler of the Node/TypeScript guide in Anthropic's mcp-builder skill (MCP TypeScript SDK v1). The spread `...(user.team ? { team: user.team } : {})` adds a `team` field only when the user has one. The expression `user.active ?? true` supplies `true` as the default for `active`.

```typescript
users: users.map((user: any) => ({
  id: user.id,
  name: user.name,
  email: user.email,
  ...(user.team ? { team: user.team } : {}),
  active: user.active ?? true
})),
```